While debugging her own web app, a front-end developer leaves the browser tools open, switches to anthropic.com and notices stored values that seem to be about measuring visits. She wonders whether the site needs them to work.

These fall under Anthropic's Analytics cookies. They are not necessary to deliver Anthropic's Services, but they enhance the Services' performance. Typical uses are analyzing website traffic or performance and understanding how a visitor interacts with the website or Services. That sets them apart from Necessary cookies, which handle basics such as authentication and security and cannot be refused.

To control how and when her personal data is shared or used, she can click "Terms and policies > Privacy choices" in the footer of anthropic.com or enable global privacy controls in her browser.